Before a board meeting, Kofi, an operations director, wants to check all the feedback on a long Claude Slides deck. Tabbing from one note to the next across the deck is slow, and he worries about missing one.

A single list of every comment is available from the header of the artifact panel, the panel that shows the deck beside the conversation. Kofi opens "More comment options," the button next to "Comment," and chooses "Show all comments." When he finds a row that needs attention, he presses Return (Enter on Windows) on it to move to that comment. Claude Design designs offer the same list by the same route. Claude Docs differs: in a doc, the header's comment button itself shows or hides the list of all comments.